**A second CA from running setup on the wrong host**

A Claude Enterprise MCP tunnel on Docker Compose can end up with a second certificate authority (CA), and a host can have its certificate replaced, if setup is run on an added host. Before starting a command such as `docker compose run --rm -T setup`, confirm which host you are on. The one permitted place to run setup is the first host.